**Questions and answers about the Claude apps and artifacts**

*Which devices can I use Claude on?*
Claude has web, desktop, and mobile apps.

*If I start a conversation on my phone, will I see it on my computer?*
Yes. Your Claude conversations sync across devices, so the same conversation is available when you move from one app to another.

*What does "artifact" mean in Claude?*
It refers to an output that you create with Claude. Code, diagrams, interactive tools, designs, decks, and living documents are all artifacts.

*Do any artifact types depend on my plan?*
Three of them do. Designs, decks, and living documents are offered on paid Claude plans.

*Where do my artifacts go after I make them?*
On paid plans, Claude saves them in the Artifacts tab. From that tab you can continue editing an artifact and sharing it.

*Is there something on the desktop for work that takes several steps?*
Claude Cowork is Claude's desktop companion for multi-step work. A free course titled "Introduction to Claude Cowork" teaches how to use it.

*I mostly write software. Is there a course for me?*
"Claude Code in Action" is a free course on using Claude for development workflows. Choose it if your interest is development, and choose "Introduction to Claude Cowork" if your interest is multi-step work with the desktop companion.